**Q: We've stopped doing design work. I figure `/ip-legal:customize` will just delete that part of my profile?**

It won't delete it. The customize skill in the ip-legal plugin of Anthropic's claude-for-legal repository has a guardrail telling Claude never to delete a profile section. When you ask to "remove" an IP type from scope, Claude is instructed to set it to `[Not currently in scope]` and to explain what drops out as a result. A second guardrail shapes how the edit is handled: Claude makes one change at a time and does not re-ask the whole cold-start interview that originally built your IP practice profile.